**Steward switch and the monthly limit**

The **Steward** switch on the Claude Ship page (**Organization settings > Claude Ship** on claude.ai) turns on PR Steward for the organization: click the switch, then click **Turn on**. PR Steward, which pushes Claude's fixes to GitHub pull requests, has no spend limit of its own until one is set. The monthly limit goes in the **PR Steward** row under **Services** at **Organization settings > Usage**. A person with only the Claude Ship Admin permission asks an Owner to set it before continuing.